# Worked example: piloting Claude Code on a shared type change

Maya leads a team that is trying Claude Code on a monorepo with three packages: `packages/api`, `packages/web` and `packages/shared`. Her pilot task is a common kind of cross-package change, updating a type in `packages/shared` and every call site that uses it in the other two packages.

**Access.** She starts Claude from `packages/api/`. The `additionalDirectories` setting lets Claude read and edit sibling packages from the same session, so she lists both in `packages/api/.claude/settings.json`:

```json
{
  "permissions": {
    "additionalDirectories": [
      "../shared",
      "../web"
    ]
  }
}
```

**Approach.** Maya applies the two techniques that help a change like this stay consistent: she gives Claude the entire change in a single session, and she has Claude plan before it edits anything. In plan mode, Claude writes the plan to a file.

**Midway.** The session runs long and compacts its context. Early conversation may not last through compaction, but Claude Code re-injects the plan file each time it compacts, so the plan is still present when Claude moves on to `packages/web`.

**Refining the setup.** For later tasks she adds hooks. In a monorepo or large codebase, Claude Code hooks can run a directory's linter or type-checker after Claude edits files, and a type-checker suits a change to a shared type.

**Before inviting more teams.** Token usage in Claude Code is affected by codebase size, so Maya looks at cost next. She sets spend limits first and widens the rollout afterward.